On his laptop, Omar ran a Claude Code command with a broken MCP server entry and saw this line, followed by the reason:

```text
Warning: 1 MCP server skipped due to invalid config:
```

He then made CI search the logs for that text. It never matched, even with the same broken entry.

Claude Code skips `--mcp-config` entries that fail validation. It prints the startup warning to stderr, with the reason for each skipped entry, when you run the command yourself in a terminal. When stderr is redirected, or a program such as a CI runner or an SDK host captures it, Claude Code prints no warning.

In those cases the skipped entries appear only in the `mcp_server_errors` field. Omar should run `claude -p` with `--output-format stream-json` and read that field from the `system/init` metadata event.